**I assumed `--kill-session-after-min` kills a session the instant the limit hits, but my Claude Code self-hosted runner let one run longer. Bug?**

That's expected. When a session reaches its `--kill-session-after-min` limit, the runner waits for a running turn to finish, or for the release to complete, before it terminates the session. The length of that wait comes from `SELF_HOSTED_RUNNER_MAX_LIFETIME_GRACE_MS`, which defaults to `900000` milliseconds, or 15 minutes.

There's no CLI flag for this; the runner reads it from the environment only. For a five-minute wait, set:

```
SELF_HOSTED_RUNNER_MAX_LIFETIME_GRACE_MS=300000
```

The value is in milliseconds even though the kill limit is in minutes. Self-hosted environments are in public beta on Team and Enterprise plans.